Carta Healthcare is a clinical data management company that was founded in 2017 and is led by CEO Brent Dover. Anthropic profiled the company on April 8, 2026, in "How Carta Healthcare gets AI to reason like a clinical abstractor." That profile listed its stack as Claude in Amazon Bedrock. It also reported that Carta Healthcare had grown 10x in the previous three years and was supporting more than 125 hospitals at the time.